**I'm new to administering Claude Tag in Slack. How can I tell an access error from Claude simply not working in a channel?**

Start with whether Claude responded. With an access or connection error, Claude usually did respond, but it couldn't reach something the request needed. That is typically one of three things: a connected service, a repository, or a capability that the sender's seat doesn't include. A message saying Claude has no GitHub access in the channel is an example. A channel that is still set to **Legacy (disabled)** behaves differently: it gets a notice or no reply at all rather than an access error, so look at that setting when a channel is silent or shows only a notice.